**Reading a heading like "Format drift (class 2)"**

A plain-language name followed by a bracketed number introduces each category of unmatched records, and "Format drift (class 2)" is the model heading. Under it come the count, example rows and the number of records that applying the fix would join. Elsewhere on the same HTML page are a freshness banner, tiles comparing rows in with rows joined, one status pill for each class and a proposal block for pending approvals, all styled per `../../shared/artifact-style.md`. The page is the data quality report of `data-consolidate`, a skill in Claude for Manufacturing.